To join a Zoom Video SDK session as host, a token needs `role_type` set to 1; a participant uses 0. The session name goes into the `tpc` claim and has to be identical to the `sessionName` the app joins with. In the Python example from the Zoom plugin's Linux troubleshooting guide, the issue time `iat` is now minus 30 seconds, the expiry `exp` is now plus 7200 seconds, and `app_key` holds the SDK key. That five-field payload becomes the JWT through this call:

```python
token = jwt.encode(payload, SDK_SECRET, algorithm="HS256")
```